# Six mistaken claims about Claude Platform's autumn 2026 releases, corrected

**"Claude Mythos 5.2 is the pricier tier that anyone can buy."** At the November 9, 2026 launch, `claude-mythos-5-2` and `claude-fable-5-2` both cost $8 USD per MTok (million tokens) of input and $40 USD per MTok of output. Both targeted demanding reasoning and long-horizon agentic work. Only organizations verified through Anthropic's verification programs, the Cyber Verification Program being one, could use Claude Mythos 5.2.

**"Zero data retention carries over to the 5.2 models."** Claude Fable 5.2 and Claude Mythos 5.2 launched with a 30-day data retention requirement. Use under zero data retention needed Anthropic's express authorization.

**"Dreams picked up both new models."** The November 9, 2026 update named only Claude Fable 5.2, and Dreams was a research preview.

**"Fast mode on Claude Opus 4.8 stopped on October 30, 2026."** That was the deprecation date. Removal was scheduled for November 30, 2026, after which `claude-opus-4-8` requests with `speed: "fast"` would return an error. Claude Opus 5.5 was the migration target for keeping fast mode.

**"Signing a member out everywhere removes them."** The Admin API beta from November 5, 2026 signed a Claude Enterprise (claude.ai) member out of Claude everywhere, but membership continued and the person could sign back in. Some things were not ended by the request.

**"Security posture results can be seen only in claude.ai."** From November 5, 2026, in beta for Claude Enterprise organizations, the Compliance API served current results at `GET /v1/compliance/organizations/{organization_id}/security_posture`. Its Activity Feed also logged changes to attestations on the **Security posture** page in claude.ai **Organization settings**.